A real estate listings site summarizes property descriptions with the Claude API after code reaches `main`. The developer wants GitHub Actions runs on that branch to be the ones trusted with credentials.

Workload Identity Federation (WIF) handles this through a federation rule, which decides which runs may exchange GitHub's identity token for a short-lived Anthropic access token:

```json
{
  "name": "gha-main",
  "issuer_id": "fdis_...",
  "match": {
    "subject_prefix": "repo:your-org/your-repo:ref:refs/heads/main",
    "audience": "https://api.anthropic.com",
    "claims": {
      "repository_owner": "your-org"
    }
  },
  "target": {
    "type": "service_account",
    "service_account_id": "svac_..."
  },
  "workspace_id": "wrkspc_...",
  "oauth_scope": "workspace:developer",
  "token_lifetime_seconds": 600
}
```

`issuer_id` points to the registered GitHub issuer. The `match` block names the subject prefix for the main branch, the audience and the repository owner. `target` identifies the service account, and the remaining fields set the workspace, the `workspace:developer` scope and a 600-second token lifetime. These values work in the Claude Console wizard or the Admin API.